**Files go up to the session; tool functions stay with you**

Local inputs and custom tool code travel in different directions when an agent migrates to Claude Managed Agents (beta). Tool functions keep running in your process: your event loop calls them whenever an `agent.custom_tool_use` event arrives and replies with `user.custom_tool_result`. Files that the agent read from disk have to be sent over. Upload them with the Files API and mount them as session `resources`, written `Resources` in C# and Go.